**My Claude Code mod calls `$.telemetry`, which comes from a different mod, and my test fails before it does anything, complaining about a noun nobody provides. What am I missing?**

Your test needs a provider. A noun is something a mod adds to `$`, and when the mod under test calls a noun owned by another mod, the test has to seat a provider for it: an inline plugin whose `engine.create` hook adds that noun. If no provider is loaded, the `$` build refuses the hook and names the noun that nobody provides, which matches the error you describe. After seating the provider, the test answers calls on the noun the same way it answers the engine's calls, by registering hooks with `on`.